**Three steps from `user.interrupt` to a stopped session on Google Cloud**

The `user.interrupt` event starts the procedure for stopping a running Claude Managed Agents session on Claude Models on Google Cloud (Anthropic managed), the Claude API run by Anthropic and reached through a Google Cloud project.

1. Send `user.interrupt` to the session, and don't follow it with a `user.message` event.
2. Wait for the session's status to become `idle`.
3. Archive or delete the session if you have no further need for it.

Revoking the creator's Google Cloud access doesn't replace these steps, since a running session continues after that.